**Beyond making engineers faster, what was Ramp's longer-term thinking about AI tools like Claude Code?**

Anthropic's customer story says Ramp, the financial operations platform, focused on optimizing its AI tools' effectiveness through organization-wide process changes, going beyond helping engineers work faster. The story describes this as a virtuous cycle in which engineers and AI systems improve together, producing compounding benefits over time. Ramp also had a view of how the job would change. It foresaw engineers focusing increasingly on high-level architecture, innovation and customer-centric problem solving, while AI handles more of the implementation details. That last part is Ramp's forecast of the future of software engineering.